Long translations in a subtitle-localization tool have started ending early, and the usage meter that the app shows its customers reads low. The tool sends the same scripts as before; only the model changed, from Claude Opus 4.5 to Claude Opus 5.6. The meter relies on a home-made characters-per-token formula.

The tokenizer, which splits text into tokens, is different. Compared with Claude Opus 4.6, 4.5 and 4.1, Claude Opus 5.6 can take up to about 35 percent more tokens for the same text, so numbers tuned for those models can now be too small.

The developer should add headroom to `max_tokens` (`maxTokens` in Java and PHP, `MaxTokens` in C# and Go), to any triggers for compaction (beta), and to cost estimates. The client-side formula should be checked against token counting on Claude Platform.